An education publisher drafts follow-up quiz explanations in bulk, submitting multi-turn conversations to Claude Opus 5.6 as Message Batches items. Its pipeline rewords earlier messages before resubmitting them. Every item completes, so the developer concludes that the rewording is harmless.

The absence of errors doesn't show that. Claude Opus 5.6 runs a prefix check when a thinking block is sent back, confirming that the `system` prompt, `tools`, and preceding messages are unchanged. An ordinary Messages API request that fails it gets a "bound to a different conversation" 400 error by default. A Message Batches item behaves differently: by default it gets no error, and the API can drop the failing thinking blocks instead.

Since the publisher can't count on batch errors to reveal edits, it should inspect the pipeline for them, make it append-only, and run the prefix check test on Claude Opus 5.6.